**Q: The docs mention "Google managed" and "Anthropic managed" Claude on Google Cloud. Are those just two billing labels for Vertex AI?**

No, they are two separate platforms. "Claude Models on Google Cloud (Google managed)" is the docs' name for Claude on Google's Vertex AI. Claude Models on Google Cloud (Anthropic managed) is operated by Anthropic.

The difference decides which features you get. The Anthropic-managed platform takes its feature availability from the first-party Claude API, not from Vertex AI, apart from a list of exceptions. Server-side `fallbacks` show the gap: Vertex AI doesn't support them, while the Anthropic-managed platform has them in beta. The exceptions include MCP tunnels (not supported) and Managed Agents webhooks (unconfirmed), so check for an exception before assuming that a Claude API feature carries over unchanged.